**Email address as identity across Claude directories**

The email address is what identifies a person in Claude centralized management, so one address appearing in two directories is one person. A directory is the set of users and groups that an identity provider syncs through SCIM. The person gets the highest matching role in the mappings table, whichever directory grants it. Removing them from one directory doesn't remove a role that the other directory still grants. This applies to multiple identity providers, in beta for enrolled parent organizations on Enterprise plans and Claude Platform.